An engineering team's chat tool drafts status updates. When the reader is on call, that one reply should be very short, while later replies can return to normal length. The tool is written in Python.

A turn-scoped system message fits: the model receives it for the current turn and stops receiving it once a later user message exists. Because the feature is in beta, the Python SDK call goes through `client.beta.messages.create` and names the beta in `betas`. The system message comes after the user turn.

```python
client = anthropic.Anthropic()

response = client.beta.messages.create(
    model="claude-opus-5-6",
    max_tokens=4096,
    messages=[
        {
            "role": "user",
            "content": "Draft a short status update on the database migration for the team channel.",
        },
        {
            "role": "system",
            "clear_at": "next_user_message",
            "content": "The reader is on call: keep this reply under 50 words.",
        },
    ],
    betas=["mid-conversation-system-clear-at-2026-08-21"],
)
```